Who signs off on a plan depends on how the organization classifies the change. A tech lead or architect receives whatever counts as higher risk, while routine changes need only the engineer's approval. A log records the plan, its revisions and the person who accepted it. These are the governance considerations that the AI-native SDLC playbook from Claude Academy attaches to plan mode in Claude Code.